**Three config questions for Claude Code: can I load settings from a file, stop it connecting to my IDE automatically, and wrap the shell commands it runs?**

All three options arrived in the same release, Claude Code 1.0.61. To load settings from a JSON file, use the `--settings` flag. To disable IDE auto-connection, set:

```
CLAUDE_CODE_AUTO_CONNECT_IDE=false
```

For wrapping shell commands, 1.0.61 added `CLAUDE_CODE_SHELL_PREFIX`. It covers both kinds of shell commands run by Claude Code: those that come from Claude and those that are provided by the user.